Claude Fable 5.2 works within a 1M-token context window and accepts both images and text as input. What it produces is text only. The amount of that text is capped: a synchronous Messages API call to Claude Fable 5.2 returns no more than 128K output tokens. The 1M figure and the 128K figure are separate limits, one for context and one for output.